**Q: We use Claude Code through Bedrock, so I assumed the newer MCP protocol negotiation doesn't apply to our local servers. Correct?**

No, it applies to Bedrock as well. Claude Code 2.1.292 changed local (stdio) MCP server connections to negotiate protocol version 2026-07-28 by default on every install, including Bedrock, Vertex and Foundry. To opt out, set:

```
MCP_PROTOCOL_NEGOTIATION=legacy
```

The release also improved startup with local servers that ignore the newer protocol check. After one slow connect, such a server is remembered for 7 days and connected the older way without the wait.